Anthropic SDKs other than Python and TypeScript, Go among them, keep auto-pagination for Claude Managed Agents (beta) behind a separate method. The plain result of a list call such as Go's `client.Beta.Sessions.List` holds a single page, and iterating it yields only that page. The separate method exposes the auto-paginating iterator, which follows the `next_page` cursor and travels forward only.